**Q: Since I restricted paths on our Google Cloud connection, Claude Tag reads files at the top of the bucket but fails on anything like `2024/may.csv`. What broke?**

This is a known limit of Claude Tag's federated agent access. When a Google Cloud connection has **Path prefixes** on `storage.googleapis.com`, the Cloud Storage JSON API can't find objects with a slash in their name, and `gcloud storage` can't read objects in folders. To reach those objects, open the **Edit connection** dialog and also list the bucket's XML API path, such as `/example-reports/`. Then have Claude use the XML API for them. Keep the trailing slash on that path, because `/example-reports` without it also matches other buckets, such as `example-reports-private`.